Of the three fields on `Attachment`, the artifact type in hillclimb state schema v2 (claude-api skill eval reports), only `ref` is non-optional. It is a string and accepts a path relative to the flow root, a `data:` URI, or a URL. `alt` is an optional string. `kind` names the artifact type and may be skipped too, since a missing value is inferred from `ref`.

```ts
{
  kind?: "image" | "svg" | "html" | "pdf" | "json" | "text" | "code"
       | "file" | "url",
  ref:  string,
  alt?: string,
}
```